**How to build the charts in an earnings-preview-single report**

These steps follow Phase 7 of earnings-preview-single, the single-company earnings preview skill in the S&P Global plugin from Anthropic's financial-services repository.

1. Load the data first. No HTML may be written until all 11 intermediate files in `/tmp/earnings-preview/` have been read: the ten data files and calculations.csv. Each gets its own `cat` bash tool call, such as `cat /tmp/earnings-preview/prices.csv`, so that its contents appear individually in the conversation. A single combined command is not allowed.

2. Open `report-template.md`, which supplies the HTML template, the CSS and the configuration for Chart.js, the charting library the report uses.

3. Call the template's pre-built helper for each figure. Custom inline Chart.js code is forbidden.

   - Figure 1: `createRevEpsChart(canvasId, labels, revenueData, epsData, revLabel)`
   - Figure 2: `createMarginChart(canvasId, labels, grossMargins, opMargins)`
   - Figure 3: `createRevGrowthChart(canvasId, labels, growthData)`
   - Figure 5: `createAnnotatedPriceChart(canvasId, labels, prices, earningsDates, ticker)`
   - Figure 6: `createCompPerfChart(canvasId, labels, datasets)`
   - Figure 7: `createPEChart(canvasId, companies)`

4. Give every call a `<script>` tag of its own and wrap it in try-catch:

```html
<script>
try {
  createRevEpsChart('chart-rev-eps', [...], [...], [...], 'Revenue ($B)');
} catch(e) { console.error('Figure 1 error:', e); }
</script>
<script>
try {
  createMarginChart('chart-margins', [...], [...], [...]);
} catch(e) { console.error('Figure 2 error:', e); }
</script>
```

With this layout, a bug in one chart is caught and logged through `console.error` under that figure's label, and it does not keep the remaining charts from rendering.